Claude Fable 5.2 keeps much of Claude Fable 5 unchanged: the API surface, the context window and output limits, the tokenizer, and adaptive thinking that is always on, where the model decides when and how much to think. The model ID does change, as this Python edit shows:

```python
model = "claude-fable-5"  # Before
model = "claude-fable-5-2"  # After
```

The migration still has breaking changes to address, such as forced tool choice returning a 400 error on Claude Fable 5.2.